**Effort as the reasoning lever on the Claude API**

Effort is the lever for getting Claude to spend fewer tokens reasoning, which means shorter thinking blocks and fewer exploratory tool calls. It addresses a different target from the other output controls. A shorter visible response comes from specifying the output shape in the prompt, and `max_tokens` is a hard ceiling, unseen by the model, that truncates a response.